**I put `fallbacks="claude-opus-4-8"` into `client.messages.create()` in the Anthropic Python SDK. What am I getting wrong?**

Three things need to change. Server-side refusal fallbacks, which re-run a declined request on another model, are a beta feature, so the call goes through `client.beta.messages.create`. The call also needs a beta flag. Finally, you name the backup model as a list of objects with a `model` key, not as a bare model ID:

```python
import anthropic

client = anthropic.Anthropic()

response = client.beta.messages.create(
    model="claude-fable-5-2",
    max_tokens=16000,
    betas=["server-side-fallback-2026-07-01"],
    fallbacks=[{"model": "claude-opus-4-8"}],
    messages=[{"role": "user", "content": "Review this incident summary."}],
)
```

The list form also accepts `server-side-fallback-2026-06-01`, while any other `server-side-fallback-*` value returns a 400. The Batches API rejects the parameter, and it is unavailable on Amazon Bedrock, Vertex AI and Microsoft Foundry.